**Q: After a fail in a Claude model × effort cost search, how many cells does that result rule out, and how far up in effort do I go?**

A fail at tier k and effort e is presumed to extend to every lower tier at that same effort e. This is the tier-monotonicity assumption, a presumption the walk makes without running those cells. The next move is rightward: more effort on tier k. How far depends on whether you have an incumbent, a cell that has already cleared the quality floor at cost c*. With one in place, step only into cells projected under c*, and stop after one or two notches. Quality is too weakly monotone in effort to justify chasing it further.